Trivia night starts in an hour, and the quiz-writing app's product manager wants traffic back the moment the database restore's last command returns. The app runs on self-hosted Claude Managed Agents, with its clients stopped since the restore began.

One check comes first. Start a session and ask the agent to run a command. If the command runs, start the clients again. If it doesn't, leave them stopped and troubleshoot the deployment.

Two follow-ups come after that. Idle cleanup was turned off in preparation for the restore, so check when it's safe to turn it back on. If any scheduled deployments were paused, ask the people who created them to unpause the ones that they still want. A restored deployment that uses the Files API also gets a `cma-server files audit` run to list files whose contents are gone.